**If I delete the wrong `uprof_` ID on Claude Platform by accident, can I bring it back?**

No. `DELETE /v1/user_profiles/{id}` can't be undone, so confirm the ID before you send the request. A user profile is the record you create for one end customer, and the delete is meant for two situations: the end customer closes their account, or they ask you to erase their data.

When only the customer's details or account status have changed, such as a rebrand or a suspension, a delete is the wrong call. Update the user profile with `POST /v1/user_profiles/{id}` instead, which changes only the fields you send.